**I spent a few minutes teaching Claude Cowork how we format decision entries and who has to sign off. Must I explain it all again next time?**

No, you can save the work as a skill of your own, a reusable version of the task that runs with your standards from then on. Once you've told Claude your rules, such as entry format and sign-off rules, send this in the same task:

```
Make what we've done in this task so far into a skill called /decision-log.
```

Then review the skill Claude produced, and save it if Claude hasn't already done so.